An investor studying legal technology wonders whether a product built on AI models is threatened or helped each time a better model arrives. Max Junestrand, co-founder and CEO of the legal AI company Legora, has made a strategic bet on the second outcome, as Anthropic's Problem Solvers page recounts.

His reasoning begins with the industry's history: prior technology changes gave legal work only incremental new ways of working. Junestrand's bet is that every new model release "raises the tide" significantly, and Legora's motivation is to build boats for everyone else. In his words: "We're thinking a lot about how to build the boats on top of that rising tide so that our system gets better with every new model released." The tide stands for model releases and the boats for what Legora builds on them.